**`bash` working directory and environment variables with async tools**

`bash` in a Claude Managed Agents cloud environment runs in the thread's shell, which all scripts of that thread share when async tools are on. The working directory and environment variables can carry over between calls, even from one script to another, but the shell can restart at any time, so don't rely on them. A call can also wait for the running one to end. A process left in the background doesn't keep the session `running`, and it can stop when the sandbox gets no calls for a few minutes.